**A marketplace plugin that loads nothing at all**

Claude Code loads no part of a marketplace plugin when it can't verify that `.claude-plugin/plugin.json`, the plugin's manifest, lies within the plugin, or within the marketplace when that marketplace is local. To find out what happened, run `/plugin`, open the **Errors** tab and read the closing reason. Here is the message for a `.claude-plugin` folder symlinked outside a local marketplace:

```text
Plugin not loaded: its manifest /home/user/my-marketplace/my-plugin/.claude-plugin/plugin.json was not read, because it resolves to /home/user/dotfiles/my-plugin/.claude-plugin/plugin.json, outside the plugin directory and its marketplace directory
```